The `/ip-legal:customize` skill, part of the ip-legal plugin in Anthropic's claude-for-legal repository, includes a guardrail titled "Flag internal inconsistency." If a requested change would make the user's IP practice profile contradict itself, Claude is told to flag the tension. Two examples are given: trademark set out of scope while a trademark watch service is configured, and an aggressive enforcement posture paired with "all C&Ds go to outside counsel," where C&D means a cease-and-desist letter.